A prompt builder that branches on which model answered last creates a delayed failure in a Claude API conversation with preserved thinking. So does a banner announcing a fallback that remains in `system` from then on. During a downgrade, the older model's response shows the unreadable blocks being dropped and nothing else. The break surfaces on the next turn served by Claude Fable 5.1, which receives blocks minted under the old prompt or tool list. Depending on what changed, the pattern is `system_rerendered`, `tool_set_changed` or `tool_schema_changed`.